Devon lives in the United States and tracks his running and sleep with a third-party health app. He is thinking of connecting that app to Claude and wants to know which Anthropic terms cover such a connection.

The document to read is Anthropic's Consumer Health Data Privacy Policy. Effective January 12, 2026, Anthropic added a link to this new policy in its Privacy Policy. It applies under two conditions together: the user is in a US state that has consumer health data laws, and the user chooses to integrate third-party health applications with Claude. If Devon's state has such a law and he connects his health app, the Consumer Health Data Privacy Policy applies to him, and he can reach it from the link in the main Privacy Policy.